Aisha is writing type definitions for her game studio's internal tooling and needs to know the top-level shape of the reply she gets when asking which workspaces a telemetry destination lists. She had assumed a bare array.

The Claude API's List Telemetry Destination Workspaces endpoint, `GET /v1/organizations/telemetry_destinations/{destination_id}/workspaces` in the beta organization API, returns an object with two fields. The first, `data`, is an array of `BetaTelemetryDestinationWorkspace` entries, holding the entries on the current page ordered newest first. The second, `next_page`, is either a string cursor for fetching the following page or null on the last page. Aisha should model `next_page` as nullable and read the workspaces from `data`. For a destination whose `workspaces.type` is `all`, the page is empty because no list exists.